# Questions and answers on access and location in effective settings

These answers refer to the Claude Compliance API call `GET /v1/compliance/organizations/{organization_id}/settings`, which returns an organization's enforced settings.

**Does `sso_enabled` mean members have to use single sign-on?**
It reports only that SSO is on. Whether it is required on every verified domain comes from `sso_claude_ai_enforced` for Claude and `sso_console_enforced` for the Claude Console, labeled "Require SSO for Claude" and "Require SSO for Console".

**Why is `organization_creation_blocked` missing from my response?**
The setting describes the entire parent organization and goes only to API keys that are not restricted to a single organization. When present, it says whether people whose email is on a verified domain are barred from creating organizations, including personal accounts, and it is true only while the parent has a verified domain. Email invitations sent by members are reported elsewhere, in `member_invites_enabled`.

**One admin setting is called "Mobile app restriction". Which field is it?**
Two fields share it. `public_mobile_apps_enabled` concerns apps such as Claude for iOS and Claude for Android and has no bearing on Claude for Intune. `managed_mobile_apps_enabled` concerns Claude for Intune, and a true value means it is allowed, not that it is set up.

**Are `us_only_inference_enabled` and `location_metadata_enabled` related?**
They answer different questions. The first, "US-only inference", says whether inference runs only in the United States, and it is reported for Claude Enterprise organizations. The second, "Location metadata", says whether Claude can use a member's approximate location, meaning city or region.